**Q: My script runs `claude -p '/code-review ultra'`, but no comment ever shows up on the PR. What's wrong?**

A `claude -p '/code-review ultra'` run exits before the findings arrive, so Claude Code posts nothing. To post non-interactively, run the `claude ultrareview` subcommand with the `--post` flag instead.

Be deliberate about adding that flag. Running the subcommand with `--post` counts as your consent, so Claude Code posts the findings without asking, as a single plain comment from your own GitHub account.

Ultrareview is Claude Code's multi-agent cloud code review and is a research preview. It can post only when it reviews a pull request on `github.com`, using Claude Code v2.1.227 or later. A branch review has no PR comment to post.